**Platform availability of domain limits for agent web tools**

Teams on Microsoft Foundry, on Claude Platform on AWS or on the Claude API can all limit the domains that a Claude Managed Agents agent searches and fetches. So can teams using Claude Models on Google Cloud, in the Anthropic managed form as well as the Google managed form. Each of these platforms lists the feature as stable. A beta header still applies to restricting `web_search` and `web_fetch` domains in Managed Agents, and its value is `managed-agents-2026-04-01`.